**The Marketplaces page: re-syncing step by step**

**Marketplaces** in claude.ai organization settings is where an Owner on a Team or Enterprise plan re-syncs a plugin marketplace, the Git repository that lists the organization's plugins.

1. Go to **Organization settings > Plugins & skills > Marketplaces**. If the organization settings list **Policy** as its own page, open **Marketplaces** instead.
2. Open the menu in the marketplace's row.
3. Select **Re-sync**, or **Check for updates** if the menu shows that instead.